`ANTHROPIC_AUTH_TOKEN`, `ANTHROPIC_API_KEY` and `apiKeyHelper` each determine which HTTP header Claude Code uses to send a credential to an LLM gateway:

| Credential source | Header |
| :- | :- |
| `ANTHROPIC_AUTH_TOKEN` | `Authorization: Bearer` |
| `ANTHROPIC_API_KEY` | `x-api-key` |
| `apiKeyHelper` | Both headers |

Putting the credential in the wrong variable delivers it in a header the gateway doesn't read, and the request fails with `401`.